**Approved, folder-limited uploads for a TypeScript Claude agent**

Three things have to be true before Claude can upload a local file from a TypeScript driver: the member is enabled, an approval callable is supplied, and an upload folder is declared. With the Anthropic TypeScript SDK's beta browser toolset, a driver that implements `file_upload` receives all three at construction:

```typescript
import { BetaNodeFilePolicy } from "@anthropic-ai/sdk/helpers/beta/toolsets/node";

const browser = new MyBrowser(backend, {
  configs: { file_upload: { enabled: true } },
  confirm: makeConfirm(), // your function; returns the approval callable
  urlPolicy, // your check on navigate URLs
  filePolicy: new BetaNodeFilePolicy({
    uploadRoots: ["/task/uploads"],
    downloadDir: "/task/downloads",
    exposeDownloadPaths: false
  })
});
```

Omitting `confirm` raises a configuration error. The folder limits come from `BetaNodeFilePolicy`, which doesn't protect a browser on another filesystem.